**What `stop_reason` `end_turn` does not tell an async tool loop**

On the Claude API, `stop_reason` `end_turn` says that Claude finished its turn and made no tool call. It says nothing about async tools, the custom tool calls that an application answers first with `"status": "running"` and completes later. One of those calls may still be running when `end_turn` comes back. A loop that exits on this value never sends that call's result, so the loop should continue until no async call is running any more.